The alert text at a ticketing platform reads "default plugin access changed" each time a certain event arrives. An administrator complains that it fired when she had only refreshed a plugin collection.

The event is `marketplace_updated` on the Compliance API Activity Feed of a Claude Enterprise organization, and it has two triggers. One is a change to the marketplace's default installation setting, which the Plugins API sets through `POST /v1/organizations/plugin_marketplaces/{marketplace_id}`. The other is an administrator or owner starting a synchronization in claude.ai. The alert should not assume the first.

A real default change has its own catch. It records that single event and no per-plugin events, even though the organization-wide value changes for every plugin that inherits the default. To show the effect on individual plugins, the alerting service must re-read their installation settings.